**Confirming that a new Agent Proxy key works**

The text `answered and took the agent proxy key` is the sign that a freshly installed key on a Claude Code self-hosted Agent Proxy is good. It appears at the end of a line labeled `API:`, and in a planned replacement it is what you wait for before revoking the old key. The command that prints this line is `doctor`, shown here on the proxy's VM with `--key-file` pointing at the key:

```bash
sudo -u agent-proxy -H /var/lib/agent-proxy/.local/bin/claude self-hosted-agent-proxy doctor --key-file /etc/agent-proxy/agent-proxy-key
```